For a market-research product, Wei built a Model Context Protocol (MCP) server whose main analysis depends on several data-gathering jobs. He tracks which small job belongs to which big job in his own table and wonders whether the protocol offers that link.

SEP-1686, the MCP tasks proposal created 2025-10-20, described the idea as nested task execution, but only as future work outside the accepted design. A task could spawn subtasks, each with its own task ID associated with the parent. The server would track subtask completion and use subtask results to advance the parent. Until all required subtasks complete, the parent would stay pending, potentially in a new `tool_required` status.

Nothing in SEP-1686 replaces Wei's table, since nesting was only envisioned there. The proposal is a historical record, and the current MCP specification is authoritative.